A templated reply about a non-disclosure agreement (NDA) should state the NDA's purpose, summarize the standard terms, give execution instructions and set timeline expectations. That holds whether the legal team is sending its own standard form, accepting the counterparty's NDA with markup, declining the request with an explanation, or renewing or extending an NDA. These four situations make up the NDA Requests category of `/legal-response`, the legal-response skill in Anthropic's Legal Productivity Plugin.